**My code compiles against the new Anthropic SDK. Does that finish the migration to Claude API version 2026-10-21?** We're coming from `2023-06-01`, and every build error is cleared.

**Answer:** It doesn't, because the migration has two separate to-do lists. One holds the code changes that the new SDK or CLI version demands. The other holds the breaking changes in the API itself, which you check one at a time, fixing those that touch your integration. For example, under `2026-10-21` a Messages API request that places a `document` block directly in an `assistant` message returns a 400 error.

Finish both lists, then test the integration against `2026-10-21`. The version upgrade and the fixes ship in a single release.